Assistant, user, assistant: that sequence is how a conversation history stores a Claude API turn in which an API-run tool such as `web_fetch` and one of your own tools were called together. The two assistant entries are the response that stopped for your tool and the response that came after it, with your `tool_result` message between them. Ordinary accumulation logic already produces this, so send all three entries, in order, in the `messages` array of subsequent requests.